**Code review: moving the Anthropic TypeScript Vertex SDK from 0.18.0 to 1.0.0**

The pull request raises the version of Anthropic's TypeScript package for Google Vertex and includes these lines, with the other client options left out:

```ts
const client = new AnthropicVertex({ openTelemetry: false });
const profiles = client.beta.userProfiles;
```

**Line 2, blocking.** `AnthropicVertex`, the Vertex client class, doesn't serve the user profile endpoints. Version 0.22.0 (2026-10-20) made the client throw an `AnthropicError` when `beta.userProfiles` or `userProfiles` is read. This assignment is a read, so on 1.0.0 it throws before any method is called. Please delete it.

**Line 1, question.** Is switching off tracing intended? Native OpenTelemetry tracing came with 0.21.0 (2026-10-14). Our service registers a global tracer provider, so without this option the SDK would create spans with that provider and they would be exported alongside our other traces. Requests would also carry trace context headers from the global propagator. If we want those spans, drop `openTelemetry: false`. If we want tracing off without a code change, setting `ANTHROPIC_OPEN_TELEMETRY=false` disables it as well.

**Lockfile, note.** The upgrade crosses 0.19.0 (2026-06-30), which bumped `google-auth-library` to `^10.2.0`. Please check whether that library's resolved version moved in the lockfile, and confirm that authentication still works.

**Description, request.** Version 1.0.0 (2026-10-21) added support for the new API version 2026-10-21 and listed it as a breaking change. The pull request description should say so and state which tests were run against the new version.